A QA engineer named Lukas needs a mock reply for tests of a tool that lists details about his team's agent note containers. Until now he has guessed at the field names.

The Claude API's beta Retrieve a Memory Store endpoint (`GET /v1/memory_stores/{memory_store_id}`) returns a memory store, a named container for agent memories, and Anthropic's example 200 response gives him a shape to copy:

```json
{
  "id": "id",
  "archived_at": "2019-12-27T18:11:19.117Z",
  "created_at": "2019-12-27T18:11:19.117Z",
  "description": "description",
  "metadata": {
    "foo": "string"
  },
  "name": "name",
  "type": "memory_store",
  "updated_at": "2019-12-27T18:11:19.117Z"
}
```

The example has eight fields. Three are timestamps (`archived_at`, `created_at`, `updated_at`), `metadata` is an object whose values are strings, and `type` is `"memory_store"`. The other values are placeholders, so Lukas swaps in his own for `id`, `name` and `description`.